Consider a Claude API chatbot with a `get_time` tool. Some user messages need a time lookup, and others can be answered in words alone. The developer wants Claude to keep the freedom to skip tools and reply in plain text, yet never to send two calls in one response. That ceiling of one call, with no call required, comes from the default `tool_choice` type, `auto`, paired with the `disable_parallel_tool_use` flag. The Python SDK form for `client.messages.create` is:

```python
tool_choice={"type": "auto", "disable_parallel_tool_use": True}
```